Output from an engineering director's teams has climbed sharply since they adopted coding agents, yet releases still sit waiting for security checks. He wonders whether other companies hit the same wall and what they concluded.

Anthropic Deputy CISO Jason Clinton addressed this in his July 21, 2026 article, "How Anthropic secures its AI-native software development lifecycle." He reported that Anthropic's software engineers on average shipped 8x as much code per quarter as they did from 2021 to 2025.

Clinton wrote that reviews, monitoring and other security processes needed to scale alongside this increased pace. Otherwise, in his words, "it becomes a formula for bottlenecks (Amdahl’s Law)." For the director, the implication of Clinton's argument is that faster code writing does not remove the wait unless review, monitoring and security work speed up with it.